**Returning an assistant turn that included a fallback hop**

An earlier Claude beta Messages API response can contain a marker separating what was produced before a fallback hop from what came after. When the caller replays that assistant turn, the marker is allowed inside `messages[].content` and belongs in the same place it originally occupied. It adds nothing to the prompt, and it is checked against neither the new request's top-level `model` nor its `fallbacks` chain. This marker is the `fallback` block, typed as `BetaFallbackBlockParam`.